**What does `allowed_callers` control on Claude's web search tool?**

*Saw it in a teammate's config with no comment.*

It sets where the search is invoked from, and that determines whether dynamic filtering happens. Dynamic filtering is the step where Claude runs code to pare down search results before reading them into context.

- `["code_execution_20260120"]` means search is called from inside code execution, so results get filtered. This is the default on `web_search_20260209` and later versions.
- `["direct"]` means Claude calls web search itself, and no filtering runs.

If your teammate wrote the following, they chose a newer tool version but opted out of filtering:

```json
{
  "type": "web_search_20260318",
  "name": "web_search",
  "allowed_callers": ["direct"]
}
```

Omit the field on that version and the code execution default takes over.